Kofi handles search visibility for an online stationery store. His manager has asked him to block every AI-related robot, and he wants to know what the store would lose before he agrees.

One of Anthropic's three robots bears directly on his work. Claude-SearchBot navigates the web to improve the quality of search results for users, analyzing online content to make search responses more relevant and accurate. Disabling it prevents Anthropic's system from indexing the store's content for search optimization, which may reduce the site's visibility and accuracy in user search results. The rule that would do so, placed in robots.txt, is:

```
User-agent: Claude-SearchBot
Disallow: /
```

Kofi can advise leaving that rule out. If the manager's real concern is model training, the robot to restrict is ClaudeBot, which has its own robots.txt entry.